**Can I write the first words of Claude's reply myself while thinking is on?**

*An old trick of mine is starting the assistant's turn with a few characters so the model continues from there. I'm moving to Claude Sonnet 5.5 with extended thinking. Will it carry over?*

It won't. That technique is called pre-filling the assistant response, and it is incompatible with extended thinking on Claude Sonnet 5.5. Extended thinking is the feature where Claude reasons in thinking blocks before delivering its final answer.

Check this even if your code never mentions thinking. On Claude Sonnet 5.5, `thinking={"type": "adaptive"}` is also the default when the `thinking` parameter is omitted, so leaving it out doesn't turn thinking off. Remove the pre-filled assistant text from your Claude API request and let Claude write its response from the start.